The `SetExtraFields` method, available on request structs in the Anthropic Go SDK, places non-conforming fields in the request body. It takes a `map[string]any`, and an entry whose key matches a struct field overwrites that field. This makes it the tool for sending a type different from the one the API specifies. For security reasons, pass it only trusted data.

```go
p.SetExtraFields(map[string]any{
	"x": 0.01, // a float where the struct has an int
})
```